The plugins page at claude.ai/customize/plugins, available in claude.ai and the Claude desktop app, is where plugins for chat and Cowork are added. An install made there belongs to your claude.ai account, for the organization you're in. Claude Code has its own paths, `/plugin` inside a session or `claude plugin install`, and those installs belong to the machine at user, project, or local scope.